Running one session at a chosen effort level, without touching the stored agent, is done through the model override in Claude Managed Agents (beta). Support for levels is checked against the model: asking for one it doesn't offer causes a 400 error on session creation. Effort isn't among the five top-level overridable fields (`model`, `system`, `tools`, `mcp_servers`, `skills`). The developer instead nests `effort` within the `model` object of `agent_with_overrides`, alongside the model's `id`.